The Lattice plugin for Claude includes three tools named for updates, out of the 20 tools on its Claude marketplace listing. That listing says employees can submit updates without leaving the conversation in Claude. The update tools are listed under these names:

```
list-updates-for-employee
get-current-update-draft
save-draft-update
```